`settings`, a field of the `BetaClaudeCodeRBACGroupDefaultManagedSettings` object in the Claude Code Managed Settings API (beta, Claude Enterprise only), is a map that holds the organization's default Claude Code settings document. It is `null` in two situations: no default settings are set, or the document can no longer be read. In the second situation the field remains `null` until the document is replaced.